**Q: Ha, fireworks just went off behind my chat in Claude Code and I never asked for them! What set that off, and can I stop it?**

If you have Anthropic's Theme examples plugin installed, Claude probably said the word "merged". The plugin sets off a short fireworks show over the theme when that happens. You can also start one yourself, and one show runs at a time. The commands are:

```
/fireworks
/fireworks auto off
/fireworks auto on
```

`/fireworks auto off` turns off the show that goes off on "merged", and `/fireworks auto on` turns it on again. Turning off the automatic show does not disable the manual command: `/fireworks` still sets off a show when you type it.